Each release forces a product marketer at a hardware startup to assemble the same kind of planning document from scratch, and the hours pile up. Anthropic described how its own team handles that document. Its January 26, 2026 article on how Anthropic's marketers build with Claude reported that the Product Marketing team used two Claude features, Skills and Projects, to create launch briefs. The reported saving was 5-10 hours per launch. Elsewhere in the same article, growth marketer Austin Lau had created Agent Skills for Anthropic's brand tone and voice, product accuracy, and best practices for Google Ads responsive search ads, which shows the sort of guidance a Skill can hold.